**Can my SaaS product make a customer's own Claude organization pay for the API calls we run for them?**

We call the Claude API from our back end for business customers, and some already have Claude organizations. I'd like their usage to land on their bill.

**Answer:** Yes, Linked billing does this. It is a beta feature on the Claude API, built on Claude Platform OAuth. Your customer approves your OAuth app a single time. That approval creates a connection that ties their Claude organization to one of your user profiles, which are records in your own organization that each stand for a customer. Once the connection exists, your back end can send Claude API requests that are billed to that customer's organization.